Share is the Claude Design control for deciding who gets access to a prototype. With it you pick which people can open the design and set each one's level: view, comment or edit. Anyone you invite must have a Claude account. A design stays closed to other people until it is shared, and on Team and Enterprise plans an organization owner decides whether sharing outside the organization is allowed.